**Trigger at the very edge of the context window, like my old loop?**

*I used to wait until the window was almost full. Moving to async summaries on the Claude API now. Same threshold? And is the extra call free?*

Start earlier, and budget for the call. Under background compaction (beta `compact-2026-09-04`), the conversation goes on sending its full history until the summary block is swapped in, so the window needs spare room for whatever turns come in during the wait. As for limits, the compaction request is counted against your rate limits the same way as any other request. While it runs, your application also holds two open requests simultaneously: the summary and the current turn.